Several agents working toward a shared goal need a structure and a way to talk to each other. The structure might be an orchestrator handing work to specialists, or a hierarchy in which senior agents manage subagents. Their efforts are coordinated through direct communication or through shared memory and message queues. Deep specialization can come from spreading Agent Skills (modular capability packages) strategically among them. Anthropic gives this overview of multi-agent architecture in its guide "Building Effective AI Agents."